Every Friday, a school principal named Mrs. Okafor posts the same reminder in her staff's Zoom chat. She asks the district's IT technician to automate it, on one condition: teachers must see the reminder as coming from her.

The Zoom Team Chat API, the user-type integration, behaves this way. As the `build-zoom-team-chat-app` skill in the Zoom plugin for Claude describes it, this API sends messages that appear as sent by a real authenticated user. It requires User OAuth with the `authorization_code` flow, and its endpoints belong to the `/v2/chat/users/...` family.

The technician should build the app around User OAuth with Mrs. Okafor as the authenticated user and call the `/v2/chat/users/...` endpoints. Zoom's other type, the Chatbot API, would not meet her condition, because it sends messages under a bot's identity, and the skill states that the two types are not interchangeable.